**Sending our workspace's display name as `workspace_id` got a 400, so I dropped the field and got a 401. What does Workload Identity Federation want?**

You hit both ways that `workspace_id` can break the exchange at `POST /v1/oauth/token`. A value that is neither a well-formed `wrkspc_...` ID nor the literal `default` returns `400 invalid_request_error`, with a message that names the expected format. Omitting the field returns `401 authentication_error` when the federation rule is enabled for all workspaces or for more than one. Send the `wrkspc_...` ID of the workspace that the token should be scoped to. The literal `default` works for your organization's Default Workspace but is deprecated, so use that workspace's `wrkspc_...` ID instead.